**Q: I'm writing input validation for a wrapper around the Claude API's organization webhook update call. How do I say which endpoint to change, and is the ID a number?**

It's a string. You identify the endpoint through the path parameter `webhook_endpoint_id`, which holds the webhook endpoint's ID and may be at most 2048 characters long. It goes in the URL, not in the JSON body:

```
POST /v1/organizations/webhooks/{webhook_endpoint_id}
```

The body carries only the fields you want to change. Your wrapper should also always attach `anthropic-beta: webhooks-2026-10-07`, because organization webhook endpoints are in beta and requests without that header return `404`. Requests return `404` as well until Anthropic turns the feature on for the organization, and organizations with HIPAA readiness enabled don't have access.